Traffic from a Claude Platform organization (API access through the Platform) can't be checked with Inference hooks, Anthropic's feature for getting a security server's verdict before inference, and neither can use through Amazon Bedrock or Google Cloud. The feature is offered to Claude Enterprise organizations. Within one, setup is limited to people in the Owner or Primary owner role, since those two roles alone carry the needed claude.ai permission, `organization:manage`.